**Matching connection symptoms to limits on a Claude Enterprise MCP tunnel**

In Claude Enterprise, an MCP tunnel depends on a tunnel stack that you run. Its tunnel client connects to the tunnel, and its proxy connects to your MCP servers. Four symptoms point to four different limits.

**Every route stopped working after you added routes.** Count them. A tunnel takes 100 routes, and the ones for an OAuth authorization server are part of the total. Going past 100 prevents the stack's tunnel client from connecting, which takes down all of its routes and not just the extra ones. Bring the count back to 100 or fewer.

**A tunnel client connected earlier and is now refused.** Count the pods and hosts that run the tunnel stack, in every cluster. The tunnel accepts 4 clients at a time. With more than 4, a client can get in at first and be turned away when it later reconnects, so the problem can surface well after the deployment. Run no more than 3, since a change can add one.

**The proxy logs `IP validation failed`.** The MCP server's address is outside the ranges that the proxy is allowed to reach. The default allows nothing but the RFC 1918 private ranges, and you can allow a further address range. Check the IP version too, because the proxy reaches MCP servers over IPv4 only.

**A single call failed and the next one succeeded.** The tunnel client's connections close routinely, at any time of day, and a call in progress at that moment can fail. The member or Claude has to send it again. Longer calls are more exposed, so long-running tools should be safe to call more than once.